**Q: Our MCP server sometimes gains or loses tools while it's running. Is there a way to let connected clients know?**

Send a notification. The Node/TypeScript guide in the mcp-builder skill of Anthropic's anthropics/skills repository, which covers SDK v1 and is only for projects already on v1, shows `server.notification()` called with a `method` to tell clients that server state has changed. Use `notifications/tools/list_changed` when the tools list changes and `notifications/resources/list_changed` when resources change:

```typescript
// Notify when tools list changes
server.notification({
  method: "notifications/tools/list_changed"
});

// Notify when resources change
server.notification({
  method: "notifications/resources/list_changed"
});
```

The guide adds a caution: "Use notifications sparingly - only when server capabilities genuinely change."